Restricted data is the second hard stop, or blocking condition, in the `supplier-quote-request` skill of the Claude for Manufacturing plugin. It covers ITAR, EAR, export-controlled, or otherwise restricted technical data. Under the skill's rule, such data must not be assembled into an outbound package without an explicit gate. The other hard stop in the skill is a mismatch between the revision in the document library and the revision on the ERP item master.